**Q: Default for Claude Code's stream idle timeout? Never touched it. Using a Claude apps gateway.**

`CLAUDE_STREAM_IDLE_TIMEOUT_MS` defaults to `300000`. At that value, a stream through a Claude apps gateway with an upstream other than `provider: anthropic` can stay on pings alone for about 12.5 minutes. A pings-only stream is one that has delivered its first response event, `message_start`, and then carries nothing but pings while Claude thinks.

That figure explains a recognizable proxy log: one or two roughly 12.5-minute requests followed by a run of `504` errors. Claude Code ended the long stream and retried without streaming. If you see that pattern, raise the value in a gateway policy.